**Bash tool status by platform**

The bash tool, through which Claude requests shell commands for an application to run, has the same status on each platform that supports it.

| Platform | Status |
| --- | --- |
| Claude API | stable |
| Claude Platform on AWS | stable |
| Amazon Bedrock | stable |
| Amazon Bedrock (bedrock-runtime) | stable |
| Microsoft Foundry | stable |
| Claude Models on Google Cloud (Anthropic managed) | stable |
| Claude Models on Google Cloud (Google managed) | stable |

Its current version is `bash_20250124`.